An e-commerce catalog team submits product-description jobs to Claude as message batches, and their Java admin report shows only the first handful. The API returns the list in pages, and the code reads just the first.

The Anthropic Java SDK's `autoPager()` method, called on a page object, walks item by item through all results and fetches further pages as needed. It can be used as an Iterable or as a Stream:

```java
import com.anthropic.models.messages.batches.BatchListPage;
import com.anthropic.models.messages.batches.MessageBatch;

BatchListPage page = client.messages().batches().list();

// As an Iterable
for (MessageBatch batch : page.autoPager()) {
    System.out.println(batch);
}

// As a Stream
page.autoPager()
    .stream()
    .limit(50)
    .forEach(batch -> System.out.println(batch));
```

The loop suits the full report, since it covers every page. The Stream form suits a summary capped at 50 batches. Neither requires the team to track page boundaries.